The operations lead at a real-estate listing service wants a single record of everything the team does with Claude. The service drafts property descriptions through Claude Platform on AWS, the Claude API that Anthropic operates and that customers reach through an AWS account. After a week of checking the AWS log, she finds that some things colleagues did in the Claude Console never appear there.

The log she is reading is AWS CloudTrail, and its reach ends at the AWS gateway. CloudTrail can capture all Claude Platform on AWS requests that pass through that gateway. Claude Console requests that reach Anthropic directly are invisible to it. In the list of available Console pages, those pages are marked **No** under **Through AWS gateway**. The Console's **Request higher limits** form does go through the gateway, so its operations can be captured. She should treat CloudTrail as a record of gateway traffic only.